With his plugin's folders finally in order, a DevOps engineer named Rafael looks at what is left: making it react to events, connecting it to an outside server, and releasing it for others. He wants to know where guidance for those steps is found.

The README of the plugin-structure skill, part of the plugin-dev toolkit for Claude Code plugins in anthropics/claude-plugins-official, names three related skills that it works well with:

- hook-development, for creating plugin hooks, which provide event-driven automation
- mcp-integration, for integrating MCP (Model Context Protocol) servers, marked "when available"
- marketplace-publishing, for publishing plugins, also marked "when available"

Rafael's three tasks line up with these in order. The README attaches the availability condition to mcp-integration and marketplace-publishing only, and lists hook-development without it.